**Long web pages crowd a news digest agent's context**

A morning news digest reads many articles per run, and a few enormous pages take up much of the model's context. With Claude Managed Agents (beta header `managed-agents-2026-04-01`), the fix is `max_content_tokens`, which caps how much fetched page content is included in the context. The setting belongs only on the `web_fetch` entry of the agent toolset, since it does not apply to `web_search`. Its value has to be a positive integer, so zero and negative numbers are invalid.

In Python:

```python
agent = client.beta.agents.create(
    name="Digest Agent",
    model="claude-opus-5-6",
    tools=[{
        "type": "agent_toolset_20260401",
        "configs": [{"name": "web_fetch", "max_content_tokens": 50_000}],
    }],
)
```

The Java and PHP name is `maxContentTokens`, and C# and Go call it `MaxContentTokens`.